**How Claude for Microsoft 365 refuses a sign-in started by an attacker**

An attacker might begin an OAuth sign-in and try to lure a user into finishing it. The Claude for Microsoft 365 add-ins block this in their authorization-code flows, which are Google sign-in for Vertex AI and MCP connector authorization. Before sign-in, the add-in creates a random value and saves it locally. Afterward it compares that saved value with the one pasted back, and if the two differ, it rejects the attempt. The value under comparison is the `state` parameter.